**Q: Someone says "my Zoom Video SDK thing is broken." What should I find out before I try to answer?**

The Zoom plugin in Anthropic's knowledge-work-plugins repository includes a reference, "Forum-Derived Top Questions (Video SDK)", that lists fast routing questions to ask first. Three of them describe the project. Start with the platform: Web, React Native, Flutter or Linux. Next comes the UI style, meaning whether the developer uses the UI Toolkit or a Custom UI. Then ask what they are building, which might be a 1:1 call, a group session, an audio-only room, screen share, recording or something similar. The same list also has you check which inputs the developer has on hand.